A developer who has spent years on web dashboards is moved onto a Mac desktop app and asked to let users enter a live video session by typing a session name and their own name. She wants a short, concrete Swift starting point.

The Zoom plugin for Claude, kept at `partner-built/zoom-plugin` in the GitHub repository anthropics/knowledge-work-plugins, has one. Its video-sdk skill includes an example called the macOS Session Join Pattern, written in Swift as a single function:

```swift
func joinSession(sessionName: String, userName: String) async throws
```

The two parameters match the two values her form collects. The function is marked `async` because it awaits a token, and `throws` because the calls inside it use `try`. The file is `skills/video-sdk/macos/examples/session-join-pattern.md` within the plugin directory.